**Does Claude Desktop send anything to Anthropic if we run it through our own provider?**

*We're setting up Claude Desktop in third-party mode with Amazon Bedrock. I assumed that meant nothing at all goes back to Anthropic. Right?*

That isn't the default. Claude Desktop, including in third-party (3P) mode where model inference runs through a provider you configure, sends operational telemetry to Anthropic out of the box. That telemetry is made up of two things: crash reports and product analytics. It carries no prompt content and no response content. You can fully disable it, either through managed configuration or, if your organization is managed from the Enterprise Admin Console, from that console.